**Separate workflow files in Agent Skills**

Separate workflow files are an option for Agent Skills on Claude Platform whose workflows have become large or complicated, with many steps. A workflow here is a sequence of steps that Claude follows for a task. The author moves the workflows into their own files and adds an instruction telling Claude to read the appropriate one for the current task. This is something to consider when size or complexity grows.